A language-tutoring app is about to launch. Its developer has run all test traffic alongside experiments and wants the deploy script to set up a clean, separate home for live traffic, then print its identifier for the config file.

On Claude Platform that home is a workspace, which keeps one environment apart from others under the same organization and billing. The Admin API creates it. With the Anthropic Python SDK, the developer stores an Admin API key in the `ANTHROPIC_API_KEY` environment variable, which the client reads, and runs:

```python
import anthropic

client = anthropic.Anthropic()

workspace = client.organization.workspaces.create(name="Production")

print(f"id: {workspace.id}")
print(f"name: {workspace.name}")
```

The returned object gives `workspace.id`, an identifier with the `wrkspc_` prefix, and `workspace.name`. A key scoped to a single workspace doesn't work for this call.